**I'm building a small terminal app and want users to watch Claude type its answer and fill in tool arguments. What do I listen for?**

Both arrive in `content_block_delta` events, distinguished by `event.delta.type`. With the beta TypeScript tool runner (`client.beta.messages.toolRunner` with `stream: true`), a `text_delta` carries answer text in `event.delta.text`, and an `input_json_delta` carries a fragment of the tool's arguments in `event.delta.partial_json`.

```typescript
for await (const messageStream of runner) {
  for await (const event of messageStream) {
    if (event.type !== "content_block_delta") continue;
    switch (event.delta.type) {
      case "text_delta":
        process.stdout.write(event.delta.text);
        break;
      case "input_json_delta":
        process.stdout.write(event.delta.partial_json);
        break;
    }
  }
}
```

The argument fragments arrive immediately only when the tool has `eager_input_streaming: true`. Without that flag, the Claude API buffers each tool-input parameter and delivers the deltas in one burst at the end.